The web-search rate limit of an organization is protected during batch processing on Claude's Message Batches API. Batch requests run with high concurrency, so the batch worker throttles the `web_search` server tool for each organization to keep that limit from being exhausted. Requests that get throttled are retried by the batch automatically, with nothing for the developer to implement. The visible cost is time, since a very large batch that depends on web search might take longer to complete.